Claude Cowork, a mode of the Claude desktop app, works in the user's own environment rather than adjacent to it. It reads what is in the folder the user points it at and writes finished outputs back. It pulls context from connected apps, including email, calendar, messaging, drive and CRM. With the user's tools, Claude takes action instead of only describing what to do.